**`CLAUDE_CODE_WEB_SEARCH_MODEL`**

`CLAUDE_CODE_WEB_SEARCH_MODEL` picks the model that runs searches for Claude Code's WebSearch tool and summarizes their results in local sessions. It accepts three kinds of value: an alias such as `sonnet`, a full model ID, or `inherit`, which means the model that requested the search.

```bash
export CLAUDE_CODE_WEB_SEARCH_MODEL="sonnet"
claude
```

If the `availableModels` setting blocks the model you name, Claude Code ignores that model. The environment variable requires Claude Code v2.1.349 or later.